**Writing a cleanup script that deletes vault credentials on self-hosted Claude Managed Agents. Is checking for a successful response enough?**

Not when your server uses a secret manager. If deletion in the secret manager fails, the request to archive or delete the vault or credential still succeeds, so your script would report success while the secret remains stored.

Add a second step. Check your server's log for a failed removal with the credential's ID, and if you find one, delete that secret yourself. Keep the credential IDs that the script processed so you can search the log for them. In AWS Secrets Manager and Azure Key Vault, a deleted secret can also be recovered until its recovery period ends.